**Finding out which service accounts are members of a workspace**

An organization admin who wants to see the service accounts in a particular workspace can get that list from the Claude API. Put the workspace's ID into the `workspace_id` segment of the path and send `GET /v1/organizations/workspaces/{workspace_id}/service_accounts`, authorized with an `org:admin` OAuth access token rather than an Admin API key. This operation is named List Service Account Workspace Members.